# When stopping or deleting leaves something behind: four Claude Code warnings

Removing, rewinding and deleting do not always have the effect a person expects. The Claude Code 2.1.359 release (January 5, 2027) added warnings for four such cases.

| Action | What the warning reports | Conditions |
|---|---|---|
| Edit or rewind the message that started a background MCP task | The task may still be running | Shown outside the terminal, when the MCP server doesn't confirm the stop |
| Run `claude mcp remove` | The server's saved sign-in couldn't be deleted | For example, when the macOS keychain is locked |
| Self-hosted runner cleans up a session | Named files may still be on disk | Written to the runner's log |
| Archive or delete a cloud session | It has files that aren't on GitHub | Claude Code on the web, some sessions started without a repository, individual plans |

The first two rows involve MCP servers, which Claude Code connects to and which can run tasks in the background. After a rewind with the first warning, treat the task as possibly active. After the second warning, the saved sign-in has not been deleted even though you asked to remove the server.

The third row is for operators: the log entry names the session's files that the runner meant to delete, which gives them a list to check.

The last row runs in the opposite direction, because the risk is losing files. Claude Code on the web also added a notice in some cloud sessions when unpushed work or files could soon be lost, and that notice says how to keep them.